CoCounsel is a Thomson Reuters product for legal and tax professionals, powered by Claude in Amazon Bedrock. As Anthropic's guide "Building effective AI agents" describes it, CoCounsel delivers expertise from 3,000+ subject matter experts and over 150 years of authoritative content. The platform processes complex contracts and tax documents, and the guide credits expert validation for the rigorous accuracy of that work.